"ZoomVideo is not defined" and "WebVideoSDK is not defined" are Zoom Video SDK for Web errors with two causes listed by the Zoom plugin: an ad blocker blocking the `source.zoom.us` CDN, or an ES module loading before the SDK script. For the first, allowlist `source.zoom.us`, or use a permitted mirror or self-hosted fallback if versions can be kept in sync. For the second, use `waitForSDK()`, a helper that polls until the SDK has loaded.

```javascript
function waitForSDK(timeout = 10000) {
  return new Promise((resolve, reject) => {
    if (typeof WebVideoSDK !== 'undefined') {
      resolve();
      return;
    }
    const start = Date.now();
    const check = setInterval(() => {
      if (typeof WebVideoSDK !== 'undefined') {
        clearInterval(check);
        resolve();
      } else if (Date.now() - start > timeout) {
        clearInterval(check);
        reject(new Error('SDK failed to load'));
      }
    }, 100);
  });
}
```